**I don't care when a remote Cowork session was created. I want the ones whose transcripts have had activity since my last run. Can the Compliance API do that?**

Yes. Call the List remote sessions endpoint with `order_by=updated_at` and either `updated_at.gte` (activity at or after the time) or `updated_at.gt` (activity after it), in RFC 3339 format:

```
GET /v1/compliance/apps/sessions/remote?order_by=updated_at&updated_at.gte=<RFC 3339 time>
```

Both filters require `order_by=updated_at`. The boundary is not exact: results can also include sessions with transcript activity shortly before the time you gave. In this mode the filter must be on every page, the time must be within the last 30 days on the first page, and `organization_ids[]` is the only other filter allowed.